**`sources.reply_mode.slack_channel` on the Claude Tag channel data source: what's inside?**

One read-only string, `slack_channel_id`. In the Anthropic Terraform provider's `anthropic_beta_claude_tag_slack_channel` data source, `sources` names the settings level behind each value in `settings`, and `slack_channel` is one of those levels. Both `sources.reply_mode.slack_channel` and `sources.model.slack_channel` hold `slack_channel_id`, the channel's identifier, which starts with `slch_`. That is the same prefix as the data source's top-level `id`. It differs from Slack's own channel identifier, which starts with `C` or `G`, such as `C0456EFGH`.